**Loading definitions and instructions only when needed**

An agent built on the Claude API may have many tool definitions and long instructions, while a given task uses only a few of them. Placing everything in the context makes the model read material it won't use. The alternative is to hold that material back and let the model load the relevant pieces. For tool definitions, the feature that does this is tool search. For instructions, the equivalent is skills.